# Code review: a Claude for Desktop config for a Kotlin MCP server

**Submitted change.** The author registered a Model Context Protocol (MCP) weather server, written in Kotlin and packaged as a JAR, in `claude_desktop_config.json`. This is the file that Claude for Desktop reads to learn which servers to launch.

```json
{
  "mcpServers": {
    "weather": {
      "command": "java",
      "args": ["-jar", "build/libs/weather-all.jar"]
    }
  }
}
```

The author's note reads: "Saved the file, closed the Claude window and reopened it. The server doesn't show up."

**Comment 1: syntax.** File syntax is the first thing to check when a server is missing from Claude for Desktop. This JSON is valid, so the cause lies elsewhere.

**Comment 2: the path is relative.** The path to the project needs to be absolute. On macOS or Linux, the entry should take this form:

```json
{
  "mcpServers": {
    "weather": {
      "command": "java",
      "args": [
        "-jar",
        "/ABSOLUTE/PATH/TO/PARENT/FOLDER/weather/build/libs/weather-all.jar"
      ]
    }
  }
}
```

**Comment 3: the app was never restarted.** A closed window does not mean that Claude for Desktop has quit, and edits to the MCP server configuration will not take effect that way. A complete restart requires quitting the application fully. macOS users press Cmd+Q or select "Quit Claude" in the menu bar. Linux users either run `pkill -f claude-desktop` from a terminal or right-click the system tray icon and select "Quit". Windows users right-click the Claude icon in the system tray, looking in the "hidden icons" menu if it is not visible, and select "Quit" or "Exit".

**Verdict.** Changes requested: use the absolute path, quit the app fully, relaunch it and test again.